**Porting an assistant to Claude Managed Agents. What do I create first, and should my tools sit under some nested `config` key?**

Create the agent first, and don't nest anything. In Claude Managed Agents, a beta API, the agent is the definition that sessions later run, and the CreateAgent body is flat. `model`, `system`, `tools`, `mcp_servers` and `skills` are top-level fields, next to `name`, `description`, `multiagent` and `metadata`.

```json
{
  "name": "Spreadsheet helper",
  "model": "claude-opus-5-6",
  "system": "You build and check spreadsheets.",
  "tools": [{ "type": "agent_toolset_20260401" }],
  "skills": [{ "type": "anthropic", "skill_id": "xlsx" }]
}
```

In Python and TypeScript the method is `client.beta.agents.create`, which adds the `anthropic-beta: managed-agents-2026-04-01` header for you. Those five fields belong to the agent. A session can change them only through the `agent_with_overrides` form of its `agent` field.